A file ID that has been cut short or changed fails validation in the Claude Compliance API even on the endpoint meant for it. The remedy is to go back to the API response that supplied the ID and copy the value afresh. This is the explanation once a wrong endpoint has been ruled out and the request still returns a 400 with `Invalid claude_file_id format` (file endpoints) or `Invalid claude_gen_file_id format` (generated-file endpoints).